**I'm a litigation paralegal and I spend half my day looking at filings. A colleague told me the Midpage plugin for Claude only covers published opinions, not what's actually being filed in cases. Is that right?**

Your colleague is mistaken. The Claude marketplace listing for Midpage Legal Research describes research into US case law, statutes and regulations, and it adds live dockets from federal and state courts. It specifically names reviewing PACER dockets and filings along with state court dockets and filings. Court opinions are one part of what the plugin reaches, and docket material from both court systems is another. Using the plugin requires a Midpage account.